# Worked example: running a TypeScript Agent SDK session in a worktree

A team keeps a trusted checkout at `/repos/shop` and creates a worktree at `/repos/shop-fix-cart` for one task. The agent should edit the worktree while its project configuration comes from the trusted checkout. The `projectConfigRoot` option, which requires Claude Code v2.1.275 or later, expresses this. It takes an absolute path.

```typescript
import { query } from "@anthropic-ai/claude-agent-sdk";

// teamServers: a record of names to McpServerConfig objects
// teamPlugins: an array of SdkPluginConfig
for await (const message of query({
  prompt: "Fix the cart total rounding bug",
  options: {
    cwd: "/repos/shop-fix-cart",
    projectConfigRoot: "/repos/shop",
    mcpServers: teamServers,
    plugins: teamPlugins,
  },
})) {
  console.log(message);
}
```

| Item | Directory used |
| :- | :- |
| Project settings and `.mcp.json` | `/repos/shop` |
| `.claude/` commands, agents, skills, workflows, routines, output styles | `/repos/shop` |
| Value of `CLAUDE_PROJECT_DIR` | `/repos/shop` |
| Working directory for hooks, helper scripts such as `apiKeyHelper`, and stdio MCP servers | `/repos/shop` |
| `CLAUDE.md` files and `.claude/rules/` | `/repos/shop-fix-cart` |

A hook that opens a relative path therefore looks under `/repos/shop`, even though the task is in the worktree. Instructions in the worktree's `CLAUDE.md` still load.

The call also passes two collections directly. `mcpServers` holds MCP server configurations by name and is `{}` when omitted. `plugins` loads custom plugins from local paths and is `[]` when omitted. The example leaves `model` unset, so the CLI's default model applies. A Claude model alias or a full model name could be supplied there.